**Q: Our eval harness runs on LiteLLM, which has a handy generic reasoning setting. Any reason not to use it when comparing Claude models?**

The sweep guide in Anthropic's eval-audit-and-sweep workshop skill says to avoid LiteLLM's generic `reasoning_effort` kwarg and send the native Anthropic parameters, `thinking` and `output_config`, instead. It gives two reasons. The kwarg maps to the legacy `thinking.type.enabled` form, which Opus 4.7 rejects. On older models it mislabels cells, the model-and-settings combinations the sweep compares. The guide, whose grid dates from early 2026, also warns that this parameter surface has moved between releases. It considers it usually worth re-checking the extended-thinking and effort docs at https://platform.claude.com/docs/en/build-with-claude/extended-thinking before you patch a harness.